Amara manages operations at a nonprofit on a discounted Claude Team plan with three Standard seats and two Premium seats. A volunteer developer wants to build a grant-tracking tool on Claude and asks how much he can spend each month without touching the budget.

The answer comes from the Team plan's monthly API credits for the Claude Platform. Team plans receive $20 per Standard seat and $100 per Premium seat, and discounted Team plans (Nonprofit, Scientists) receive the same amounts. Credits for all seats are pooled into one monthly balance, capped at $500.

For Amara, three Standard seats give $60 and two Premium seats give $200, for a total of $260 a month. The pool is calculated from the seats on the plan when the credits are granted. A team with six Premium seats would receive $500, not $600, because of the cap.